`ClaudeForFoundationModels` is the GitHub repository (github.com/anthropics/ClaudeForFoundationModels) of Claude for Foundation Models, the Swift package that gives iOS and macOS apps App Attest authentication with the Claude API. App Attest lets genuine installations of an app call Claude directly from the device. To configure it, an app passes the client ID of its Claude Console app integration, a value of the form `clid_...`, to `.appAttest(clientID:)`. The package is in beta: it requires the OS 27 betas, and APIs might change during the beta.